An engineer choosing a model for the subagent tasks in an agent system on the Claude API faces the same priority as someone building a real-time application: keep latency and price as low as possible. That priority also applies to intelligent processing at high volume and to deployments that watch cost closely yet still need strong reasoning. The Claude model suggested as a first candidate in all these cases is Claude Haiku 5.5.